The developer of a text adventure game is reconciling an invoice. Each Claude API request stores world lore for an hour and the current scene for five minutes, and she cannot tell which tokens were charged as what.

Prompt caching with mixed lifetimes is billed from three token positions. `A` marks the last cache hit, `B` the last 1-hour `cache_control` block after `A` (or `A` itself if none exists), and `C` the last `cache_control` block. The charges are cache read tokens for `A`, 1-hour cache write tokens for `(B - A)`, and 5-minute cache write tokens for `(C - B)`. A `B` or `C` larger than `A` is necessarily a cache miss. If her request has `A` at 6,000, `B` at 9,000 and `C` at 10,000, she pays for 6,000 read tokens, 3,000 1-hour write tokens and 1,000 5-minute write tokens.